`mcp_toolset` entries and the `mcp_servers` array work as a pair in the beta MCP connector, and each Claude Messages API request that uses the connector includes both. An item in `mcp_servers` gives the connection details of a Model Context Protocol (MCP) server, meaning its URL and authentication. The matching `mcp_toolset`, placed in `tools`, determines which of that server's tools are enabled and how they are set up. In Python the two arguments look like this:

```python
mcp_servers=[
    {
        "type": "url",
        "url": "https://example-server.modelcontextprotocol.io/sse",
        "name": "example-mcp",
        "authorization_token": "YOUR_TOKEN",
    }
],
tools=[{"type": "mcp_toolset", "mcp_server_name": "example-mcp"}],
```